**Two kinds of retry in a Claude app eval**

The word "retry" covers two separate concerns in a runner that evaluates a Claude-powered application, and each has its own rules.

The first is the response to a 429 or overloaded error, where the pacing of retries matters. The runner should wait before trying again, vary the wait with random jitter, and give up after a capped number of attempts. A loop that retries with zero delay does harm in two ways: it quietly multiplies cost while the account is rate limited, and it can turn a single transient 429 into the collapse of the entire batch.

The second is re-running a case that failed. Here the question is bookkeeping. Once a case has more than one attempt, there are several candidate grades, transcripts and `usage` records, and the runner needs an explicit rule for which attempt's values land in the results. The default rule is strict per-attempt scoring. Under it, a case that failed first and passed only on the re-run counts as a fail. A team may choose a different rule, but it should do so deliberately. Whichever rule governs the score, every attempt counts toward cost, including those that failed.

Retries must also be visible. The runner stores the retry count with each attempt, so that anyone reading the results can compare the number of attempts run with the number scored. Without that record, a run that made many more calls than it graded looks ordinary in its data, and the difference surfaces only on the bill.